**`exp` in a Claude Managed Agents workload authorization grant**

`exp` is the expiry time of a workload authorization grant, the JWT that Anthropic signs so an agent in Claude Managed Agents can request an access token (beta, by request). It falls no more than 45 seconds after the grant is issued. The documented example shows the full 45 seconds:

```json
{
  "iat": 1796745600,
  "nbf": 1796745585,
  "exp": 1796745645
}
```

Here `iat` is the issue time, and `nbf`, the not-before time, sits 15 seconds earlier than `iat`.